# Anatomy of a tool call in Claude Code traces

Claude Code can export distributed traces (beta) through OpenTelemetry. A tool call is described by a parent span, `claude_code.tool`, with child spans for the permission wait and for the run. Each of the three has a `duration_ms` attribute, and each measures something different.

| Span | What `duration_ms` covers |
| - | - |
| `claude_code.tool` | Wall-clock time, including both the permission wait and execution |
| `claude_code.tool.blocked_on_user` | Waiting for the permission decision |
| `claude_code.tool.execution` | Running the tool body |

The parent identifies the tool in `tool_name`. From Claude Code v2.1.346, both children repeat the parent's `tool_name` and `tool_name_safe` (a form free of user-chosen names), and `blocked_on_user` also repeats `tool_use_id` and `gen_ai.tool.call.id`.

## The permission outcome

On `claude_code.tool.blocked_on_user`, `decision` is `accept`, `reject`, or `cancelled`. For the first two, `source` says where the decision came from, for example `config`, `hook`, or `user_temporary`. A `cancelled` value means that Claude Code stopped waiting and didn't run the tool, and `source` then names what ended the wait. With `user_abort`, a message needing immediate delivery interrupted the turn while the permission prompt or auto mode check was still pending.

## The execution outcome

`claude_code.tool.execution` sets `success` to `true` or `false`. After a failure, `error` holds a category string such as `Error:ENOENT` or `ShellError`, or the full error message if `OTEL_LOG_TOOL_DETAILS` is set. On v2.1.268 or later, `error_class` carries the category as an identifier, with every character other than a letter, digit, or underscore turned into `_`. `Error:ENOENT` thus becomes `Error_ENOENT`, and the category stays available even when `error` holds the full message.